**When the Anthropic git proxy is unnecessary**

The Anthropic git proxy, which has Anthropic serve git for the sessions on a Claude Code self-hosted runner, is optional. A runner that reaches your git host using its own credentials doesn't need it. Such a runner is also not tied to one host: its git works with any git host, whereas the proxy serves a session only when all of the session's repositories are on github.com. Self-hosted environments, where these runners operate, are in public beta on Team and Enterprise plans.